**Decision guide: does your Linked billing app need Offline access?**

In Linked billing, a Claude Platform OAuth beta feature on the Claude API, customers link their Claude organization to your OAuth app and pay for the Claude usage in your product. Each link creates a connection, and each connection hands you an access token. That token can bill only its own customer and expires within 1 hour. A refresh token obtains fresh access tokens with no new prompt to the customer, and the **Offline access** setting lets your app ask for one.

The choice depends on how your back end bills. The operator service account, the only account allowed to bill linked customers, can use its own credential and name a customer's user profile. It can also bill through a customer's OAuth access token, which counts as the operator but is limited to that customer.

| Your situation | Offline access |
| --- | --- |
| You bill only with the operator's own credential | Off |
| Code that you don't fully control calls Claude for a customer, such as an agent in a sandbox | On |
| You want every billed request to use the customer's own access token | On |

The last two rows are the cases in which you bill with customers' tokens.

To switch it on, use the app's **Permissions** tab in the Claude Console. That allows you to request the `offline_access` scope. When you send each customer to approve, request both scopes:

```
billing:attribution offline_access
```

Make the decision before customers link. Enabling **Offline access** afterward does not give you refresh tokens for existing connections: every linked customer has to approve again. You don't unlink them first.